Right after installing the Bondery plugin from the Claude marketplace, or when asking what Bondery is or what it can do, a user is meant to get an introduction to this personal relationship manager and to the skills available to them. Among the plugin's six skills, the one that gives that introduction is named onboarding.